Low effort and turning off thinking both aim at quicker, cheaper Claude responses on the Messages API, but they differ in how well they carry over between models. A low effort setting works on a model that can turn off thinking and on a model that always thinks, such as Claude Sonnet 5.6. A request that turns off thinking through `thinking.type` works only on the first kind and fails on the second.